A freelancer maintains a PHP booking site for a yoga studio and wants Claude to write class announcements. She has a Python example open in another tab and is unsure which names carry over to PHP.

The Anthropic PHP SDK for Claude Platform has its own conventions. It is installed with Composer together with Guzzle:

```bash
composer require "anthropic-ai/sdk" "guzzlehttp/guzzle:^7"
```

The SDK provides `Anthropic\Client` and `Anthropic\Messages\Model`. The Messages API call takes named arguments, and the token limit is camelCase `maxTokens`, where Python uses `max_tokens`. Claude Opus 5.6 is `Model::CLAUDE_OPUS_5_6`.

```php
<?php

require 'vendor/autoload.php';

use Anthropic\Client;
use Anthropic\Messages\Model;

$client = new Client();
$message = $client->messages->create(
    model: Model::CLAUDE_OPUS_5_6,
    maxTokens: 1024,
    messages: [['role' => 'user', 'content' => 'Hello, Claude']],
);
print_r($message->content);
```

The reply sits in `$message->content`. Replacing the greeting with the class schedule turns this test into the announcement writer.